From a terminal or a CI job, Workload Identity Federation resources on Claude Platform can be administered without SDK code. An administrator's shell supplies an `org:admin` token in `ANTHROPIC_AUTH_TOKEN`, while an automated workload leaves the federation token exchange to the tool, just as it would with the SDK. The tool is the `ant` CLI. Non-human identities are managed with `ant organization:service-accounts`, registered OIDC providers with `ant organization:federation:issuers`, and the bindings from an issuer to a service account with `ant organization:federation:rules`.